A freelance wedding photographer keeps track of her clients, her deadlines and her follow-ups in her own Machine. She also uses Claude to draft emails and plan her week, and she wonders whether the two can be linked instead of living apart.

The answer is a plugin called The Machine, listed in the Claude marketplace at claude.com/marketplace/plugins/the-machine. According to its listing, the plugin "Connects Claude to your own Machine." The connection is to the user's own Machine, so in her case it would be hers.

She also wants to know who built it. The listing names the maker as The Machine, the same name as the plugin itself, and it carries the label "Anthropic verified." To find it, she opens the plugin's page in the Claude marketplace, where the maker and the verified mark both appear.